Zero telemetry and generally no off switch are the marks of shadow adoption, which is what follows when a security team refuses requests to use AI agents. Approval without controls has a different cost: incidents, the first serious one of which will set back the company's AI program. This account of a blanket "no" and an uncontrolled "yes" comes from Jason Clinton, Anthropic's Deputy CISO, in his CISO guide to agentic AI.